The Zoom Video SDK UI Toolkit, Zoom's ready-made video interface for web applications, ships with more than a video grid and media controls. As the Zoom plugin's pre-built video UI guide describes it, the toolkit includes in-session chat with emoji support and a participants list with host controls such as mute and remove. Its settings panel handles device management, quality statistics and theme selection, and its reactions feature covers emoji reactions and raised hand. The Zoom plugin is part of Anthropic's knowledge-work-plugins repository.